The `matter-workspace` skill in the regulatory-legal plugin of Anthropic's claude-for-legal repository classifies each new matter in two ways during its intake interview. For matter type, the regulatory-legal categories are rulemaking, comment period, gap remediation, agency inquiry, enforcement response, standing topic and other. For confidentiality level, the choices are standard, heightened and clean-team. Choosing heightened prompts extra care in cross-matter settings.